People who want to learn about their ancestors' lives, places, stories and primary historical records while talking with Claude have a plugin in the Claude marketplace aimed at that purpose. It treats genealogy and family history as more than a list of names and dates, according to its own description. The plugin is called AncestralFire.